A dashboard showing sentiment and action items while a Zoom meeting is in progress can be fed from the live transcript. In the Zoom plugin's example (anthropics/knowledge-work-plugins), the analysis is performed by an AI service that the developer supplies, which receives `data.text` from each `transcript` event streamed by the RTMS SDK. The two results go to `updateDashboard`. The plugin's AI Companion guide titles this pattern Real-Time AI Processing.

```javascript
rtmsClient.on('transcript', async (data) => {
  const sentiment = await analyzesentiment(data.text);
  const actionItems = await extractActionItems(data.text);
  updateDashboard({ sentiment, actionItems });
});
```